**Q: A coworker told me the way to make a custom subagent in Claude Code is to run `/agents` and click through the wizard. Is that how it's done?**

That advice is out of date. Claude Code 2.1.198 removed the `/agents` wizard. Two routes replace it. You can ask Claude, in plain language, to create or manage subagents for you, or you can edit the contents of this directory directly:

```
.claude/agents/
```

If your coworker learned the workflow on a version earlier than 2.1.198, that would explain the suggestion, since the removal came with that release.